**Q: Compose-based MCP tunnel, project's over. What do I run, and which files are safe to leave on disk?**

Decommissioning takes three steps for MCP tunnels on Claude Platform, which are in research preview. First, stop the stack:

```bash
docker compose down
```

Second, archive the tunnel from the **MCP tunnels** list in the Claude Console. Third, remove the stored credentials:

```bash
sudo rm -rf data
```

The `data/` directory holds the private keys and certificates, plus `data/tunnel-token` in the programmatic flow. Under the manual flow, the token lives in your shell environment instead.

As for leftovers, `config/` and `docker-compose.yaml` contain no secrets. Keep them if you expect to re-provision the tunnel, or delete them too. These steps are for planned teardown. A suspected breach follows a different procedure, and Claude Enterprise has separate removal steps.